A beekeeping log app lets its agent advise on hive inspections. Mid-season, the developer drafts a settings screen where a keeper could swap anything during a conversation: the model, the standing instructions, the skill set and the connected services.

Most of that screen can't work on Claude Managed Agents (beta). Once a session has been created, only two parts of its agent configuration are open to change: `tools` and `mcp_servers`. Even those can be updated only when the session's status is `idle` and no workflow run is open. The `model`, along with any `inference_geo` pin in its configuration, stays as it was at creation, and so do `system` and `skills`. The mid-conversation screen should therefore offer tool and MCP server choices only. The other settings belong on the screen that starts a new session, where agent configuration overrides can set them.